Ben, a bakery owner, asked Claude to draft a slide deck about opening a second shop. The numbers are rough and half the slides are placeholders, so he wants to know whether anyone else can already see the deck before he has finished it.

The deck is a Claude artifact, meaning something Claude makes to be put in front of someone, such as a design, a deck, a document, a dashboard, or a small interactive tool. Artifacts start private to the person who made them. Ben doesn't have to hide the draft after creating it. It opens beside his conversation, where he can edit it and come back to it later.

When the deck is ready for his business partner, he can share it. Artifacts are available on Free, Pro, Max, Ultra, Team, and Enterprise plans.